Scores of 9/10 and 7/10, up from 7/10 and 4/10, came at a price of $0.1266 and $0.0952 per task instead of roughly $0.02 for a Haiku 4.5 agent deciding ten insurance claims. Sonnet at low effort gained nothing from the same change: it posted 8/10 twice, against 9/10 and 8/10 unassisted. The change, measured in the Claude Cookbook cost optimization guide of August 9, 2026, was giving each model Opus to consult through the Claude API's beta advisor tool.